**Can the Compliance API tell us when an admin signs off on a security control?**

*We use Claude across the company, and admins mark security controls as done or as accepted risks. Is there a log of that somewhere?*

Yes. Those sign-offs are called attestations, and an organization records them for its security controls on the Security posture page. The Compliance API's Activity Feed logs changes to them as activities of type `org_security_control_attestation_updated`, and you can send those activities to a security information and event management (SIEM) system.

Keep one limit in mind when you read the log: the feed does not record every change. A period with no activity for a control does not show that the control's attestation stayed the same.